**Never used async tools before. What is the "reference" that each call gets, and what am I supposed to do with it?**

Nothing on your side. The Claude API adds short text to running results and late results, and that text gives each async call a short reference. Only Claude uses it.

The reference is not the call's `id`. Your application doesn't send it or parse it, and your results keep pointing at their call through `tool_use_id`:

```json
{ "type": "tool_result", "tool_use_id": "toolu_09", "status": "running", "content": "Deploy check 6 started." }
```

It also doesn't prove that a result is real, so it can't serve as evidence that some text came from your tool.